A developer who wants extremely thorough sessions on the Claude API might look for a secret effort setting beyond the published values, but there is none. Anthropic's example of a session that defaults to parallel subagents simply runs its requests at `xhigh`, one of the documented effort values, placed at the top level of every request with no beta header needed. That effort setting is one ingredient of the pattern called an orchestration mode.